**Q: I review plugins for my team. What security practices does Anthropic's plugin-dev toolkit teach authors of Claude Code plugins?**

The plugin-dev (Plugin Development Toolkit) README lists four practices under the heading "Security First", and says that all of the toolkit's skills emphasize them:

- **Input validation in hooks.** Hooks are the plugin's event-driven automation, and they should validate their input.
- **HTTPS/WSS for MCP servers.** Model Context Protocol servers should use these protocols.
- **Environment variables for credentials.**
- **The principle of least privilege.**

Security First is one of four best-practice groups in the README. The other three are Portability, Testing and Documentation.